`connector-map.md` is a reference file in the smb-router skill of Anthropic's Small Business plugin, published in the GitHub repository anthropics/knowledge-work-plugins. For each skill in the plugin it records the connectors (links to outside tools such as QuickBooks or Shopify) that are required, the ones that are optional, and the zero-connector fallback that works with no tools connected. The router consults it so that it does not recommend something that will partially fail and can offer the fallback path instead.